**`/insights` in Claude Code**

`/insights` generates an HTML report that analyzes your recent Claude Code sessions on the machine where you run it. The report covers four areas: which projects you work in, how you use Claude Code, where things go wrong, and which features to try. The command is not available in cloud sessions.

```
/insights
```